**Can I change the branch or mount path through Update Session Resource?**

*The name suggests I can patch any field on the resource. What does the body accept, and is there a size limit?*

The body accepts one parameter only. For the Claude API's Update Session Resource endpoint (`POST /v1/sessions/{session_id}/resources/{resource_id}`, Managed Agents beta), that parameter is `authorization_token`, a required string holding the resource's new authorization token. Its length must be at least 1 character and at most 4096, so an empty string is out of range. Fields such as `mount_path` and `checkout` appear in the example response for a GitHub repository, but they are not body parameters here. Token rotation is also currently supported only for `github_repository` resources.